A platform engineer at a software agency, Dmitri, has been asked to set up a container for the credentials that the agency's Claude agents will use during their sessions. He knows the feature exists in the Managed Agents beta, but he isn't sure which HTTP method or path to call, or what comes back.

The call he needs is Create a Vault in the Claude API: a `POST` request to `/v1/vaults`. It belongs to the Managed Agents beta, and the example request carries `anthropic-beta: managed-agents-2026-04-01`. A successful call answers with status 200 and a `BetaManagedAgentsVault` object, the record of a vault that stores credentials for agents. Dmitri sends a JSON body such as this one:

```json
{
  "display_name": "Example vault",
  "metadata": {
    "environment": "production"
  }
}
```